Someone looking for all the pieces of a Claude app eval made through `/claude-api build-eval` may need to check more than one place. The runner script and the input examples can live anywhere in the user's codebase. Run transcripts are in `traces/` directories, and those, together with the eval's other artifacts, are found under `.claude/hillclimb/<flow>/`, where `<flow>` is the name of the evaluated flow.